`tenant_id`, `session_id`, and `model` are three fields of the Inference hooks prompt frame whose type is string or null. The prompt frame is the JSON body sent to a Claude Enterprise organization's AI security server before inference starts. `tenant_id` opaquely identifies the organization. `session_id` opaquely identifies the conversation when one exists, and must not be parsed; for Claude Code it is a best-effort identifier asserted by the client. `model` gives the public model identifier when available.